A revenue leader asked the same question about a stalled deal on two different days and worried she might get two different stories. She wants answers she can trace and rely on from one run to the next. Claap's listing for its Claude plugin makes a claim on exactly this point. According to Claap, answers come back sourced and consistent instead of being re-derived on every run. The reason it gives is that the answers are read from Claap's structured fields, the labelled data Claap builds from calls and emails, rather than inferred from raw recordings each time. For the revenue leader, that means her question draws on stored fields, which is Claap's explanation for the consistency.